**Claude Opus and Claude Sonnet with missing required tool parameters**

Claude Opus and Claude Sonnet differ in how they handle a Claude API request whose user prompt lacks the information to fill every required parameter of a tool. Claude Opus is much more likely to recognize the gap and ask the user for the value. Claude Sonnet might ask as well, particularly if it is prompted to think before it outputs a tool request, but it might instead infer a reasonable value. The comparison is between the two model families and is not tied to a version number.